EFS costs, for the beta Enterprise Frontier Safeguards on Claude Models on Google Cloud (Anthropic managed), come from your cloud provider. Anthropic doesn't charge for EFS. The provider bills you for storage, reads, writes and key operations, plus any network transfer that applies. On that last item, note that Anthropic reads and writes your bucket from its own regions, and this can affect what you pay for transfer.